**Which of five credentials is this laptop using?**

An IT support technician inherits a developer laptop holding several keys, tokens and logins, and needs to predict which one gets used. Claude Code chooses in a fixed order:

1. Cloud provider credentials, when `CLAUDE_CODE_USE_BEDROCK`, `CLAUDE_CODE_USE_VERTEX`, or `CLAUDE_CODE_USE_FOUNDRY` is set
2. `ANTHROPIC_AUTH_TOKEN`
3. `ANTHROPIC_API_KEY` (once approved, in interactive mode)
4. Output of the `apiKeyHelper` script
5. `CLAUDE_CODE_OAUTH_TOKEN`
6. Anthropic profile and federation credentials
7. Subscription OAuth credentials from `/login`

If the organization has the developer sign in to its LLM gateway with a company account, that sign-in replaces items 2 through 7. A sign-in to a Claude apps gateway overrides the whole list. A profile written by `ant auth login` holds sixth place only when named in `ANTHROPIC_PROFILE`, and otherwise ranks below `/login`. The technician runs `/status` to confirm the active method.